**Q: I just installed Anthropic's small-business plugin and assumed the Salesforce connection ships in the plugin manifest. It does, right?**

No, it is not in the manifest. The plugin's `crm-autopilot` skill reaches Salesforce through the Headless 360 server, and the business owner adds that server as a custom connector. Two properties of the server explain why it is left out: its address is per-org, meaning specific to each Salesforce organization, and it has its own OAuth client. Adding the connector is therefore the owner's step, separate from installing the small-business plugin from the anthropics/knowledge-work-plugins repository.